A developer maintains a customer-support agent for a bike-rental company on Claude Managed Agents. Her code sets `betas` explicitly on SDK calls. To pick up the newer memory behavior, she appends a second value, and her memory store calls start returning `400` errors.

The two values are mutually exclusive on memory store endpoints. There, the `agent-memory-2026-07-22` beta header is a replacement for `managed-agents-2026-04-01`, and a request carrying both is rejected with a `400`. This `betas` list triggers the error:

```json
["managed-agents-2026-04-01", "agent-memory-2026-07-22"]
```

The fix is a swap, leaving the new value in place of the old one:

```json
["agent-memory-2026-07-22"]
```

She should make the change on her memory store calls, since those are the endpoints to which the replacement rule applies.